**Finding disagreement and habitual privacy on a team**

Before AI agents join a team's work, two things are worth thinking through. One is which readiness question would split the team's opinion most, among searchable information, clear owners, the right tools, checked agent work, and a written north star goal. The other is what the team keeps private merely out of habit and could deliberately open up. Both prompts form the lesson reflection on multiplayer AI readiness in "Building Effective Human-Agent Teams," a course from Claude Academy.